# How to Start a Claude Cowork Session

Claude Cowork is the mode of Claude in which you describe a task and Claude carries it out. The way you begin depends on the surface you open and on which message box your account shows.

**Desktop, web, and mobile.** Chat and Cowork share one home on these surfaces.

1. Open the latest Claude Desktop app, the "Home" tab at claude.ai, or the latest Claude for iOS or Claude for Android.
2. In the bottom left corner of the message box, select "Cowork."
3. Describe the task.
4. Select "Chat" when you want a regular conversation again.

A desktop or mobile app that lacks the Cowork option needs an update, with one exception. Accounts on the new Claude experience, which merges chat and Cowork, show neither "Chat" nor "Cowork." There you type the task into any conversation and Claude takes it from there. Pro, Max, and Ultra plans have this experience, and so do Team and Enterprise plans where "Chat and Cowork unified" is turned on.

**Chrome.** Click the Claude icon in the Chrome toolbar. The Claude in Chrome side panel opens straight into a Cowork session and offers no selector between chat and Cowork. Every paid plan includes it, although an Enterprise owner has to enable both Claude in Chrome and Cowork in the cloud first.

**One choice to make beforehand.** A task can run without drawing on your memory or adding to it. Open the "+" menu and turn off "Memory" before you start the task.